**Where programmatic tool calling fits best: fan-out, large results, search**

Programmatic tool calling suits three workload shapes on the Claude API:

* **Fan-out or parallel operations** over many items, for example checking 50 endpoints or looking up 20 records.
* **Large tool results** that code can filter, aggregate or summarize before they reach Claude's context.
* **Agentic search and retrieval**, in which iterative querying and result filtering make up most of the workflow.

In each case Claude writes code that invokes the tools inside a code execution container, which must be tool version `code_execution_20260120` or later.